**Q: Bug report or my mistake? My Claude API weather bot has thinking on. A user asked one question, Claude called the tool a few times, and the total output went past my `max_tokens` value.**

That's expected. `max_tokens` is enforced request by request. A tool loop, where Claude asks for a tool, your code returns a `tool_result`, and Claude carries on, counts as a single assistant turn even when it takes several requests. Each of those requests gets its own `max_tokens` limit, so the value puts no bound on the turn overall, and the combined output can be larger than the number you set. When you want to steer the size of the full turn, use a task budget, which gives Claude a target for that turn.